**`access_token` and `refresh_token` in a `200` refresh response**

`access_token` and `refresh_token` both come back new from a successful Linked billing refresh (Claude Platform OAuth, beta), and both must be stored. Anthropic's Python sample turns `expires_in` and `refresh_token_expires_in` into Unix-second expiries by adding them to `issued_at`, a timestamp taken just before sending. Both token fields use `field(repr=False)`, which keeps them out of a printed `ConnectionTokens`.

```python
tokens = ConnectionTokens(
    refresh_token=body["refresh_token"],
    access_token=body["access_token"],
    expires_at=issued_at + body["expires_in"],
    refresh_expires_at=issued_at + body["refresh_token_expires_in"],
)
```